**Hard-coded versions in `ant apply` files: needed or not?** *My nightly deployment uses a reviewer agent, which uses a skill. I assumed I'd bump a version number by hand after each change.*

No manual bump is needed. With the `ant apply` command of the Claude API's `ant` CLI, files reference each other by relative path, and agent and skill references are pinned to the version that was just applied. Edit the skill or `agents/reviewer.md`, and everything referencing it is updated in the same run.

Paths also work as a key inside an object, and neighboring keys such as `access` are kept. In the deployment's frontmatter:

```yaml
agent: ../agents/reviewer.md
environment_id: ../environments/cloud.yaml
resources:
  - path: ../memory_stores/review-notes.yaml
    access: read_write
```